**Decision guide: what Anthropic's Python SDK does with an incoming value**

CLAUDE.md, the contributor guide in the anthropics/anthropic-sdk-python repository, gives different answers depending on where a value comes from and what depends on it.

*Does the Claude API already check it?* If so, the client leaves it alone. Media types and lengths are for the server to reject. When the client needs a cap for its own safety, the cap has to be configurable, as `AgentToolContext.max_image_base64_bytes` is, and `None` is the only off-switch.

*Do the type annotations already forbid it?* Contributors assume that callers run a type checker, so runtime validation isn't scattered around. A forbidden value also isn't quietly coerced. Treating an explicit `None` as "unset" for a parameter whose type doesn't allow `None` is a workaround that should be dropped.

*Would a wrong value be a security problem?* Here the code validates explicitly and rejects anything unknown. A permission or security decision reads an unrecognized value as a denial.

*Is it data from a stream of events?* Unknown data passes through. Accumulators match the event types they know and return everything else unchanged, as `lib/sessions/_accumulate.py` does. A field that is present on `message_delta` replaces the snapshot's value even when it is `[]`, so the guard is `is not None`, not truthiness. A `signature_delta` replaces too.

*Is it a variant in an exhaustive dispatch?* The chain ends like this:

```python
if TYPE_CHECKING:
    assert_never(x)
```

A new variant then becomes a type error for maintainers and does nothing at runtime. Outside `TYPE_CHECKING`, the call would raise in the user's code on a value that the SDK version doesn't know yet, so that placement is ruled out. Checks against several types pass a tuple to `isinstance`.